**Okay, I've discovered a `get_weather` tool on an MCP server. How do I actually run it, and what does success look like?**

Use the `tools/call` method and pass the tool's `name` with its `arguments`. This is the shape in Model Context Protocol (MCP) version 2026-07-28, with the required `_meta` fields left out for brevity (every real request MUST include them):

```json
{
  "jsonrpc": "2.0",
  "id": 2,
  "method": "tools/call",
  "params": {
    "name": "get_weather",
    "arguments": {
      "location": "New York"
    }
  }
}
```

A successful sample reply has a `result` like this, where `content` is an array of items, here one text item:

```json
{
  "resultType": "complete",
  "content": [
    {
      "type": "text",
      "text": "Current weather in New York:\nTemperature: 72°F\nConditions: Partly cloudy"
    }
  ],
  "isError": false
}
```